**Q: Windows user here. Our project's `.mcp.json` is a link to a file on a network share, and so are some project agents and commands. Will Claude Code load them?**

Yes, once you trust the folder. Claude Code 2.1.354 (December 21, 2026) changed the behavior on Windows so that project agents, project commands and `.mcp.json` files that link to a network share load once the folder is trusted. Trust is the condition, so if the linked items are missing, check first whether you've trusted that project folder. The change was specific to Windows. Run `claude --version` to confirm that your installed version is 2.1.354 or later.